The claims department at an insurer has just changed how it routes disputed claims. Marcus manages the agent that helps with this work, and he asks whether last quarter's test scores still tell him anything.

According to Anthropic's article "Don't let infrastructure slow down your agent build" (December 14, 2026), evals, the scored tests of an agent, need maintenance in order to give a high-quality signal. Anthropic recommends two habits. When the business process changes, the team refreshes both the frozen copy of the data, a time-stamped replica of backend records used to build the evals, and the test cases themselves. Separately, experts should check regularly that the graders, which score each result, still score in the correct way.

For Marcus, the routing change is the trigger. He takes a new data copy, updates the cases, and asks senior adjusters to review the graders.